You have given your Claude-based support bot the company's product information, and you want its replies to rest on that material. The recommended mechanisms are citations and fact-checking, both of which serve to ground a response in what was provided. Grounding responses this way is how Anthropic advises developers to reduce hallucination in a customer support chatbot, and it counts as one of the chatbot's guardrails.